A build engineer, Callum, has scripts that run when Claude Code creates or removes a worktree, a directory that a session can work from. His creation script prints tidy JSON but ends with status 1 after a harmless warning. He assumed that only status 2 stops anything, yet the worktree is never created.

These scripts are hooks on the `WorktreeCreate` and `WorktreeRemove` events, and both have exit code rules that differ from events such as `PreToolUse`. For `WorktreeCreate`, any non-zero exit code makes worktree creation fail, no matter what the hook's JSON says. For `WorktreeRemove`, any non-zero exit code makes removal fail if the directory still exists afterward.

Callum therefore ends the creation script with `exit 0` whenever creation should succeed. In the removal script, he keeps in mind that a non-zero code fails the removal when the directory has been left behind.